Whether to report where a downloaded file was saved depends on who can open it. With the browser use tool on the Claude API (`browser_toolset_20260801`), supply a `path` only if the bash tool, `file_upload` or another tool sharing the environment can read that location; if none can, the application-assigned `download_id` alone identifies the file. Along with `download_id` and `url`, an optional `size_bytes` may be given. These fields form a `state_changes` entry in the `browser_state` block of the call in progress when the transfer ends, with type `download_completed`.